**This round I only edited my tool definitions. How do I record that on the variant in a hillclimb `state.json`?**

Use the optional `target` field with the value `"tools"`. A `Variant` in the `hillclimb/v2` schema can be as small as `{ "id": "baseline" }` or `{ "id": "v1" }`, because `id` is its only required field. On top of that you may add a `label` string, a `description` string, and a `target` chosen from `"system_prompt"`, `"skill"`, `"tools"` or `"code"`.

```json
{
  "id": "v1",
  "label": "Tool rewrite",
  "description": "Shorter tool descriptions",
  "target": "tools"
}
```

Any of the three extras can be dropped, since the renderer shows the fields that are present and hides those that are absent.